**The sample note bundled with clinical-note-extract**

The clinical-note-extract skill, part of the healthcare plugin in Anthropic's GitHub repository anthropics/healthcare, pulls structured records out of clinical notes. Each field carries its value and the verbatim span of text it came from. The skill ships with an example input at `plugins/healthcare/skills/clinical-note-extract/assets/sample-note.md`. Its heading reads "SYNTHETIC SAMPLE — NOT A REAL PATIENT", so the patient, the clinicians it names and every measurement in it are invented.

In form, the file is a pulmonary consult note for chronic obstructive pulmonary disease (COPD), dated 2024-03-14. After the patient header come the reason for consult, the history of present illness (HPI), past medical history (PMH) and medications. A pulmonary function test (PFT) table follows, with columns for pre-bronchodilator values, post-bronchodilator values and percent predicted. FEV1, for instance, is listed as 1.08 L before, 1.21 L after and 47 percent predicted. The note closes with an interpretation and a numbered assessment and plan.

Much of the text is not a plain statement that the patient has something now. The fictional patient denies chest pain and hemoptysis, had a DVT in 2015, and has a mother with emphysema. The plan calls for ruling out alpha-1 antitrypsin deficiency and for monitoring for pneumonia after an inhaled steroid is started. One test, DLCO, is recorded as not performed.

These statements are the kind that the skill's output format covers. Findings are tagged on three independent axes: `presence` (present/absent/possible), `temporality` (current/historical/hypothetical) and `experiencer` (patient/family_member/other). When a value is missing, the skill's README specifies an explicit null with a reason and never a guess.